**Where `StreamEvent` messages come from in the Python Agent SDK**

An app that wants partial message streaming events from the Python Agent SDK receives them as `StreamEvent` messages, but only after opting in. With default options the SDK doesn't include these partial events. The setting that enables them is `include_partial_messages` on `ClaudeAgentOptions`, which has to be changed from `False` to `True`. If a message loop never sees a `StreamEvent`, this is the option to check.

```python
options = ClaudeAgentOptions(
    system_prompt="You are an expert Python developer",
    include_partial_messages=True,
)
```